**Zoom Phone has one endpoint to delete a user's call log and another to delete their call history. I'm assuming they take the same OAuth scope?**

They do. The granular scopes reference in the Zoom plugin, a partner-built plugin in anthropics/knowledge-work-plugins, maps Delete a user's call log and Delete a user's call history to an identical set of three granular scopes:

- `phone:delete:call_log`
- `phone:delete:call_log:admin`
- `phone:delete:call_log:master`

The scope name says `call_log` even for the call history endpoint, and the reference lists no separate history scope for it. Both endpoints list the unsuffixed form alongside the `:admin` and `:master` variants.